An export script at a language-quiz publisher has been pulling Claude audit data more often than planned, and the developer wants to see each time it read from the Compliance API. She filters the Activity Feed for `anthropic_access` and finds nothing that matches the script's schedule.

That filter selects the wrong events. `anthropic_access` belongs to Access Transparency, a feature for eligible customers that records views of covered content by Anthropic personnel. What the organization itself does lies outside the feature.

The publisher's own API calls, admin actions and Compliance API reads are covered by the standard event types of the Compliance API Activity Feed. She should remove the `anthropic_access` filter and look among those standard types for the script's reads, keeping the filtered view for Anthropic staff access alone.